**What `mcp dev mcp_server.py` prints**

`mcp dev mcp_server.py` starts the MCP Inspector, the browser-based server testing tool in the Python SDK for the Model Context Protocol (MCP), and prints a local URL. That URL starts with:

```
http://127.0.0.1:6274
```

The inspector may open by itself. If it does not, copy the full printed URL, not only the beginning shown above, into a browser.